An airline uses a crew-scheduling assistant from a software vendor, and it also applied to Anthropic itself and was approved. The vendor downgrades the airline, clears its eligibility setting, and finds the status field still filled in. A developer considers repeating the removal.

The remaining value fits how Enterprise Frontier Safeguards (EFS) works on Claude Platform. Removing the platform's eligibility mark from a user profile doesn't end an approval that Anthropic gave to the customer's own application. So `programs.efs` (`Programs.Efs` in C# and Go) can keep or regain its value.

For the airline, EFS through the vendor ends when the traffic moves. The vendor should confirm that the airline's requests now go through the workspace without EFS and still include its user profile ID. If the airline holds its own bucket, it is asked before that move.